**Which headers does the Claude API's Get Bundle Plugins call take? I assumed `anthropic-beta` was a required single string.**

Neither assumption matches the definition. Get Bundle Plugins, the beta Claude Tag endpoint at `GET /v1/organizations/claude_tag/bundles/{bundle_id}/plugins`, lists two headers, and both are marked optional. The first is `anthropic-version`, which is a string. The second is `anthropic-beta`, whose type is an array of AnthropicBeta values, so it is typed as a list and not as one plain string.

Anthropic's curl example for this endpoint still sends both of them, together with the API key in an `Authorization` header:

```
-H 'anthropic-version: 2026-10-21'
-H 'anthropic-beta: experimental-claude-tag-2026-10-21'
-H "Authorization: Bearer $ANTHROPIC_API_KEY"
```